**Which languages are strong besides English?**

Rafael coordinates exhibitions for a travelling photography show with stops in Lisbon, Lyon, and Hamburg. The wall captions exist only in English, and he wonders whether an AI assistant is any good outside that language before he starts on the three local versions.

His itinerary matches Claude's strengths. Claude, Anthropic's AI assistant, is best at English because of its training data, but some other languages it is especially good at are Portuguese, French, and German. Rafael can give Claude a caption and ask, "Translate this into Portuguese, French, and German."

If the tour adds a city with a different language, Claude may still help, since it knows more than a dozen languages and can translate between them. Its success varies from language to language, though. Portuguese, French, and German are examples of its stronger languages, not a complete list.